**`409 scan_pending`**

`409 scan_pending` is the Claude Enterprise Plugins API response to a request to serve a plugin version whose `content_scan` has `status` `processing`, while content scanning is on for the organization. If a version in that state is already the served one, the scan withholds the plugin from members. The request is allowed, and the scan withholds nothing, when `status` is `completed` with `assessment` `pass` or `warn`, or when `content_scan` is `null` because the version was never scanned.